**Q: For Amazon Bedrock, is a Claude API organization strictly required to hold user profiles, or is there an alternative?**

There is one alternative: an organization on Claude Platform on AWS. Both Amazon Bedrock and Claude Models on Google Cloud (Google managed) accept user profiles created there in place of ones from a Claude API organization. You still link each sending AWS account or Google Cloud project to whichever organization creates the profiles.

The cost is visibility, as user profiles on Claude Platform on AWS don't always report restrictions or bans. Decide before linking, because you can't undo a link yourself. And if you also serve end customers on the Claude API, create every profile in the organization that serves them there.